**Q: Is there a way to handle my GitLab projects without leaving Claude Code?**

Yes. The Claude plugin marketplace lists a plugin named GitLab, described as a GitLab DevOps platform integration. It connects Claude Code directly to your GitLab instance. From inside your Claude Code workflow you can then manage repositories, work with merge requests, monitor CI/CD pipelines (continuous integration and delivery), track issues and edit wiki documentation. According to the marketplace listing, the GitLab plugin gives full access to GitLab's DevOps lifecycle tools.